**The `date` parameter of Get Chat Project Usage**

`date` is an optional query parameter of the Claude API's beta Get Chat Project Usage endpoint, which serves Claude Enterprise organizations whose API key has the `read:analytics` scope. It selects the single day for which project activity is reported. The value is a UTC date in YYYY-MM-DD format and cannot be earlier than 2026-01-01. A request carries either `date` or the range parameter `starting_date`, never both.

```
GET /v1/organizations/analytics/apps/chat/projects?date=2026-03-02
```